Most of an executive assistant's work comes after a call ends: a follow-up meeting to arrange, an email to prepare, and colleagues to identify. He wants to know whether a meeting transcription tool for Claude has anything for these steps, or only for reading past conversations.

Grain's listing in the Claude marketplace includes four tools beyond its meeting, search, deal and coaching tools:

```
suggest_calendar_event
suggest_email_draft
myself
list_workspace_users
```

Two names begin with "suggest": `suggest_calendar_event`, named for calendar events, and `suggest_email_draft`, named for email drafts. These match his scheduling and email chores. The tool `list_workspace_users` is named for listing the users of a workspace, which relates to his question about colleagues. The remaining tool is called `myself`. All four appear under the Tools heading on Grain's page, alongside tools such as `list_meetings` and `fetch_meeting_notes`.